**File name and size rules can meet `null` in Inference hooks**

A rule based on what an attached file is called or how big it is has to cope with unknown values, which arrive as `null`. Images, for instance, come with neither a name nor text, and this example has no size:

```json
{
  "type": "attachment",
  "file_name": "q2-report.txt",
  "media_type": "text/plain",
  "size_bytes": null,
  "text": "Q2 revenue grew 14% quarter over quarter..."
}
```

In this Claude Enterprise feature, the original name or path is `file_name`, the original size is `size_bytes`, and available content (document text, audio transcript, link metadata) is `text`.